**How many plugin IDs a Claude Tag Bundle request can hold**

Two hundred distinct IDs is the maximum for `plugin_ids` in a request that adds a plugin to a Claude Tag Bundle. A list of exactly 200 distinct IDs is within the limit, while 201 is over it. The Claude Tag API (a beta limited to Claude Enterprise organizations) refuses an oversized list with status `400`, and the remedy is to trim it to 200 or below. The value in `error.details.error_code` is `plugin_limit_exceeded`.